Hyphens in one place, an underscore in the other: enabling automatic context summarization from TypeScript involves two look-alike strings that are easy to swap. The hyphenated one belongs in the `betas` array, and the underscored one is the `type` of an entry in `context_management.edits`. Both go into a single `client.beta.messages.create` request to the Claude API. Together, `compact-2026-01-12` and `compact_20260112` turn on compaction, a beta for Fable / Mythos 5/5.1/5.2, Opus 4.6+ and Sonnet 4.6+.

```typescript
const response = await client.beta.messages.create({
  model: "claude-opus-5-6",
  max_tokens: 16000,
  messages,
  betas: ["compact-2026-01-12"], // beta flag
  context_management: { edits: [{ type: "compact_20260112" }] }, // edit type
});
```